**Q: Our pilot worked. What changes when we take Claude to the rest of the firm, and what needs governing?**

That step is Phase 3, Scale, in the adoption roadmap of Anthropic's guide "Claude for the legal industry." Plugins and skills that worked during the pilot are rolled out to more teams through admin-managed plugin marketplaces. New hires start on day one with already-encoded workflows, which the roadmap says makes onboarding faster. For governance, it recommends aligning as a team on an intentional framework. That means having an understanding of how skills are quality-controlled, how they are tested before being rolled out, and how they are maintained after deployment so that they stay up to date and functional.